`check_jti` can be disabled for a federation issuer, the registered OIDC identity provider in Workload Identity Federation for the Claude API. By default, JWTs with a `jti` claim are single-use and a repeat exchange fails with `jti_reused`. Disabling `check_jti` is a last resort for token sources that cannot rotate often enough to avoid that failure. The cost is the loss of replay protection for every federation rule on that issuer.